**We've set up blocked labels. What's a good way to prove the Microsoft 365 connector is actually honoring them?**

To test sensitivity label blocking (beta, Enterprise plans), prepare two items. The first is a OneDrive or SharePoint file with a blocked Microsoft Purview label that doesn't apply encryption. The second is an email with a blocked label, sent from another account. Allow a few minutes after you label them, and 30 minutes after you change your blocklist. Then ask Claude to open the file and the email with the Microsoft 365 connector. Claude should either respond with a message explaining that it can't show their content or say that it can't find them.